Setting a thinking token budget narrows the model choice to one on two platforms. Claude Haiku 4.5 is the sole option for Messages API requests on Microsoft Foundry hosted on Azure, and the same holds on Amazon Bedrock when the bedrock-runtime offering is not the one in use. Claude Opus 4.5 is not listed for the feature on either. That feature is extended thinking, enabled with `thinking.type: "enabled"` and `budget_tokens`.